# Worked example: sorting latency ideas for a Claude voice assistant

A team runs a voice assistant on the Claude API. Callers hear silence whenever the model thinks or a tool runs. The team reviews two ideas.

**Idea A: a holding phrase.** When a tool call begins, the application speaks a few words such as "Let me look that up." This fills the gap from the application's side, as a status line naming the active tool would on a screen. The call takes about as long as before, but the silence is broken. The team judges it on how soon the caller first hears anything, and records time to first text and time to finish next to that figure, because display-type changes can delay the real answer.

**Idea B: something newly released.** An engineer finds an unfamiliar setting in the Claude Platform release notes. The team asks five questions. Could it reduce the number of calls? Shorten time to first token (TTFT)? Cut output tokens? Speed up output? Reduce time spent outside the model? One yes is enough to make a feature, model or setting a candidate.

Suppose one answer is yes. The team then places the setting by what it changes:

1. If it leaves the model's abilities alone and affects only the wait or its visible part, it is a request and display setting.
2. If it changes what the model sees or writes, it is a loop and output change.
3. If it buys seconds with dollars, capability or answers, it is a tradeoff.

**Outcome.** Both ideas go through the eval. The holding phrase is a familiar technique and the setting is new, and the same rule covers each.